**Top-level fields of the Bedrock Archive Session response**

Archive Session, the beta Claude API endpoint that archives a Managed Agents session on Amazon Bedrock, responds with a session object. Anthropic's example 200 response has nineteen top-level fields, in this order: `id`, `agent`, `archived_at`, `budget`, `created_at`, `created_by`, `environment_id`, `metadata`, `outcome_evaluations`, `resource_arn`, `resources`, `stats`, `status`, `title`, `type`, `updated_at`, `usage`, `working_directory` and `execution_identity`. The object's type name is `BetaManagedAgentsBedrockSession`.